Handing a finished skill to its user calls for a distributable form, and the skill-creator guide specifies a zip file. A skill here means a folder holding a SKILL.md file plus any scripts, references and assets that extend what Claude can do. The zip file should be made when the skill is ready, and it is then shared with the user. This stage is Step 5 of the guide's skill creation process, titled "Packaging a Skill". The guide lives in anthropics/claude-plugins-official, where the plugin-dev plugin's skill-development skill keeps it as `references/skill-creator-original.md`.